**Our token endpoint expects a client secret. Where does it go on a self-hosted Claude Managed Agents server?**

Store it in a file and give the server the path. With the `oauth_exchange` credential supplier for a model gateway, `inference.credentials.exchange.auth.type` sets how the server authenticates to the OAuth token endpoint. For a client secret, use `client_secret_basic` or `client_secret_post`. Either one requires `exchange.auth.secret_file`, the path of a file that holds the secret.

Setting `exchange.auth` also makes `inference.credentials.exchange.client_id`, the server's OAuth client ID, required. The ID and path below are examples:

```yaml
inference:
  credentials:
    exchange:
      client_id: "my-cma-client"
      auth:
        type: client_secret_basic
        secret_file: /etc/cma/client-secret
```

An exchange needs `token_url` and `grant_type` in the same group too.